**Implementation Guidelines in SEP-2640**

The Implementation Guidelines of SEP-2640, the Model Context Protocol (MCP) Skills Extension proposal (created 2026-04-23, status Final), are recommendations for interoperable implementations and are not part of the normative specification. They include a sketch of how a host application might connect skills served over MCP to its existing skills support. That sketch is illustrative: each host may structure its tools, naming and routing to suit its own architecture. The aim is for an MCP-served skill to load and read through the same mechanics as a filesystem skill while staying tagged with its origin.